A wine importer's supplier portal uses Claude for live tasting-note rewrites and for an overnight bulk job that reprocesses whole catalogues through Message Batches. The developer hoped to charge both to each supplier's Claude organization. One supplier, meanwhile, buys Claude through a cloud marketplace.

Linked billing, in beta on the Claude API, can't cover every case. Two kinds of request can't be billed to a customer:

- Requests to an endpoint that can't bill a customer. The Messages API (`/v1/messages`) can, except with billable code execution, but Message Batches and Claude Managed Agents can't.
- Requests for a customer whose organization can't be billed this way, such as one billed through AWS, Google Cloud, or Azure marketplaces.

To serve these, the developer sends them as requests that the developer pays for, with `billing_policy.bill_to` set to `self` or with no `billing_policy` at all.